**Replay order when a workflow resumes**

Replay is how Claude Code resumes or relaunches a dynamic workflow run: it walks through the agents in the order they start, and completed agents hand back their saved results. That holds until the first agent whose prompt differs from the previous run, because you edited the script or an earlier agent returned something different. That agent runs again, and so does every agent after it, including ones that had completed. A script that started A, B, C, D and is edited to start A, C, B, D gets A from cache and reruns C, B, and D.